**Sending the archive request twice**

A script that is unsure whether its request to archive a federation rule went through can send the same request again. If the rule was archived the first time, the second response gives back the rule, and its `archived_at` value is the original one. This property is called idempotency, and in the Claude API it applies to Archive Federation Rule, the endpoint at `POST /v1/organizations/federation_rules/{federation_rule_id}/archive` that archives a rule binding an external OIDC identity to Anthropic.